The comps-analysis skill in the market-researcher plugin of anthropics/financial-services gives a rule for borderline peers in a comparable company analysis: "When in doubt, exclude the company." It follows the skill's list of comparability red flags, such as different fiscal year ends or materially different business models. The skill adds its reasoning in one line: "Better to have 3 perfect comps than 6 questionable ones."